**Q: I'd love to stop starting each day by sorting through new issues. Does the Claude Code, Level 2 workshop from Anthropic cover anything for routine work like that?**

That case is the workshop's own example. In the step called "Have it done before you log on," you put recurring work on a schedule. Claude Code then triages new issues overnight and opens draft pull requests for the small ones, so the work is waiting for you when you log on. The pull requests in this setup are drafts, and they are opened for the small issues rather than for every issue. Anthropic says attendees leave with a scheduled run that has work waiting each morning.